**`key` in the Claude API beta computer toolset**

`key` is the action in the computer toolset of the Claude API's beta Messages reference that presses a key or key-combination on the keyboard. Its input type is `BetaComputerKeyInput`. To combine modifiers with a key, the parts are joined with "+", as in "ctrl+s", "alt+Tab" or "ctrl+shift+Escape". The block below uses a placeholder `id`.

```json
{
  "type": "tool_use",
  "id": "example_id_4",
  "name": "key",
  "toolset_name": "computer",
  "input": { "text": "alt+Tab" }
}
```